**I figured I could ask for camera and mic access after the user is already in the Zoom session. Is that fine in Flutter?**

The Flutter troubleshooting guide in the Zoom plugin for Claude advises the opposite order. A Zoom Video SDK Flutter app should request its runtime permissions before init or join, not afterward. The guide names three of them: camera, microphone, and Bluetooth connect, with the last one applying on newer Android versions. This advice appears among the guide's checks for failed SDK initialization, so move the permission prompts ahead of the `initSdk` and `joinSession` calls.